Late one night, the storage layer behind Tomás's MCP server for a genomics lab breaks while a client is checking on a long analysis. His handler returns a home-made code with the message "oops", and the client's author cannot tell what went wrong.

In the MCP Tasks Extension, which lets a server answer `tools/call` with a task handle that the client polls, this is a protocol error case. SEP-2663 (Final status, created 2026-04-27) says servers MUST return the standard JSON-RPC error `-32603` (Internal error) for internal errors. It adds that servers SHOULD provide informative error messages that describe the cause.

Tomás replaces his custom code with `-32603` and rewrites the `message` so that it says the task store could not be read. The code is a requirement, and the descriptive message is a recommendation. SEP-2663 records the design as accepted, and the current MCP specification remains authoritative.